**Q: I assumed I'd have to write my own webhook server and WebSocket handling just to print a Zoom transcript with `@zoom/rtms`. True?**

No. In the minimal example from the partner-built Zoom plugin's RTMS SDK Quickstart, the SDK starts the webhook server automatically when you use `rtms.onWebhookEvent`, and it handles all WebSocket complexity. Your handler ignores anything that isn't an RTMS start event, creates a client, registers callbacks and joins:

```javascript
import rtms from "@zoom/rtms";

const RTMS_EVENTS = ["meeting.rtms_started", "webinar.rtms_started", "session.rtms_started"];

rtms.onWebhookEvent(({ event, payload }) => {
  if (!RTMS_EVENTS.includes(event)) return;

  const client = new rtms.Client();

  client.onTranscriptData((data, timestamp, metadata) => {
    const text = data.toString('utf8');
    console.log(`${metadata.userName}: ${text}`);
  });

  client.join(payload);
});
```

The callback is registered before `client.join(payload)` is called.